**Q: More contracts just landed in the data room. I assume the column setup from my last tabular review is gone and I have to describe it all again?**

You don't need to start over. The tabular-review skill in the corporate-legal plugin of Anthropic's claude-for-legal repository writes its schema, the typed column list, to `.review-schema.yaml` next to the output. The skill calls this file the reusable artifact: you can edit it, add a column or re-run it against new documents. When Claude builds a schema, it is told to show it to you and get confirmation before fanning out to one sub-agent per document. A re-run with an existing schema looks like this:

```
/corporate-legal:tabular-review --schema .review-schema.yaml --docs ./vdr/02-Contracts/
```